The Connector Placeholder Convention, as applied in Step 4 of the estate-and-tax-brief skill in Claude for Financial Advisors, turns on the data rather than on the list of systems. If one system is unavailable but another returned an account's titling and beneficiary, the brief carries that value and names where it came from. Only when none returned it and the advisor has not supplied it does Claude say where the data would come from, offer the manual fallback of pasting or uploading the account list or titling, and continue without waiting. That account's rows are marked "— pending [custodian]".